**Worked example: Okonkwo Mechanical's paid social account**

The ad-manager skill's diagnostics reference (`small-business/skills/ad-manager/reference/diagnostics.md` in the GitHub repository anthropics/knowledge-work-plugins, part of Anthropic's Small Business plugin) explains how to read an ad account without fooling yourself. It illustrates its cutoffs with 30 days of paid social advertising for Okonkwo Mechanical:

```
Account            USD 3,100 spent, 41 leads, USD 76 each
                   Trailing 90-day average: USD 58 each. 31% worse. Watch.

Spring Tune-Up     USD 1,840, 34 leads, USD 54 each. Frequency 2.1. Working.
Emergency Repair   $   860,  7 leads, USD 123 each. Frequency 4.6. Problem.
                   Frequency says this audience is used up, not that the
                   offer is wrong.
Brand Awareness    $   400,  0 leads. No conversion event on this campaign.
                   No verdict — it was never set up to be measured.
```

The yardstick is the account's own trailing 90-day average of USD 58, because internet benchmarks do not know this owner's market. At 31% worse, the account falls in the Watch band, which covers cost per result 15-40% worse than average. Spring Tune-Up beats the average, and Working requires cost per result within 15% of it or better, with volume steady or rising.

Emergency Repair is more than 40% worse, the Problem cutoff. Its frequency, the number of times the average person saw the ad, is 4.6, and anything above 3-4 in a month marks an exhausted audience.

Brand Awareness receives "No verdict", the status for campaigns with no conversion tracking or too little volume. The reference prefers that label to a confident judgment on nothing.

Its one-sentence summary is that the account looks 31% worse than usual, and almost all of that is one saturated campaign plus USD 400 a month going somewhere nobody is measuring.